**Where `2026-10-21` and `managed-agents-2026-04-01` go when unpausing a deployment**

Two values recur in Anthropic's example calls that unpause a Managed Agents deployment through the beta Claude API. The value `2026-10-21` is sent in the string header `anthropic-version`, while `managed-agents-2026-04-01` is sent in `anthropic-beta`, a header typed as an array of `AnthropicBeta` values. A workspace ID can travel in a third header, the string `anthropic-workspace-id`. All three are optional headers of the endpoint named Unpause Deployment, `POST /v1/deployments/{deployment_id}/unpause`.